**The Remote Control status panel**

The status panel opens when you run `/remote-control` a second time in an interactive Claude Code terminal session that is already connected to Remote Control, the feature for continuing a local session from claude.ai/code or the Claude app.

```text
/remote-control
```

The panel shows the session URL and a QR code, either of which connects another device to the session. It also offers a way to disconnect Remote Control. Disconnecting from the panel ends only the remote link, and the local session in your terminal keeps running.